A sales coach tracks how many messages her reps trade with a buyer before a contract is signed, and she is looking for evidence that an AI agent upstream can shorten those threads.

Carl Johnson of Anthropic gave one such example in his September 30, 2026 article on rebuilding inbound sales. Ojas, one of Anthropic's inside sales reps, used to exchange about 10 emails to close a deal. With the buying agent in place, it took him about six. The buying agent is a chat agent built on Claude Managed Agents (beta) that answers prospects' questions about pricing, security and data, then recommends a plan and seat count.

Johnson offered Ojas as an illustration of reps starting conversations already knowing what the customer needs and what they have been told. The figures describe one rep, not an average across the team.